An event-planning assistant must look up the weather for several cities and still show its reply live. Its developer has begun hand-writing code that stops the stream, calls a weather function, and starts a new request.

The Claude API TypeScript SDK has a beta tool runner, `client.beta.messages.toolRunner`, which runs tools across the turns of a conversation. Passing `stream: true` makes it stream, and it is consumed with two nested loops. The outer loop steps through the runner's iterations, one message each. The inner loop reads the stream events of that iteration.

```typescript
import Anthropic from "@anthropic-ai/sdk";
import { betaZodTool } from "@anthropic-ai/sdk/helpers/beta/zod";
import { z } from "zod";

const client = new Anthropic();

const getWeather = betaZodTool({
  name: "get_weather",
  description: "Get current weather for a location",
  inputSchema: z.object({ location: z.string() }),
  run: async ({ location }) => `72°F and sunny in ${location}`,
  eager_input_streaming: true, // option form: SDK 0.136.0 and later
});

const runner = client.beta.messages.toolRunner({
  model: "claude-opus-5-6",
  max_tokens: 64000,
  tools: [getWeather],
  messages: [{ role: "user", content: "What's the weather in Paris and London?" }],
  stream: true,
});

for await (const messageStream of runner) {
  for await (const event of messageStream) {
    if (event.type === "content_block_delta" && event.delta.type === "text_delta") {
      process.stdout.write(event.delta.text);
    }
  }
}
```